Amara, a release engineer, asks Claude Code to remove a folder whose name is held in a variable. The PowerShell tool is enabled, and Claude issues:

```powershell
cmd /c rd /s /q "C:\$name"
```

The command is denied with no prompt. Amara is puzzled about how Claude Code judged the target, since the folder name appears nowhere in the command text.

When Claude Code evaluates the target of a `cmd` deletion, it treats a PowerShell variable that follows literal text as empty. Here `$name` comes after the literal `C:\`, so the command counts as a removal of `C:\` itself. A drive root is a system path, and by default Claude Code denies `rd`, `rmdir`, `del`, and `erase` run through `cmd` against system paths in every permission mode. This `cmd` check requires Claude Code v2.1.283 or later.